**`form_input` in the browser use tool**

`form_input` is a member of `browser_toolset_20260801`, the Claude API's browser use toolset, whose calls your application executes in its own browser. It sets a form element's value directly. The `target` is a `RefTarget`, an element reference such as `ref_2`, and `value` is a `string`, `number` or `boolean`. A checkbox takes a `boolean`. A select takes either an option's value or the option's visible text. The optional `tab_id` defaults to the active tab.